On her MacBook, Priya installed Claude Code with npm. Now and then, starting an unattended task fails with `Error: claude native binary not installed.`, although the tool worked minutes earlier and works again shortly after. She has taken to simply retrying.

The failing piece is Claude Code's background service, which has to start for the background sessions shown in agent view (`claude agents`, research preview). On a macOS npm installation, npm lays down a placeholder while it replaces the binary during a self-update. Before Claude Code v2.1.257, a service start inside that install window ran the placeholder and failed with the error Priya saw. Version 2.1.257 fixed it: a start during a self-update waited for the install instead of running the placeholder. Moving to v2.1.257 or later removes the need for her retries in this case, which is specific to npm installations on macOS.